**`/rewind` in Claude Code**

`/rewind` returns a Claude Code session to an earlier checkpoint, a restore point made at each prompt that starts a turn. It can restore code, conversation, or both, or summarize part of the conversation from a message you select. Pressing `Esc` twice does the same. Checkpoints are saved with the conversation, so a resumed session can still rewind to them. A Bash command's changes are not undone for files Claude hadn't already edited with its file editing tools in that conversation.

```
/rewind
```